A systems administrator is writing an internal setup guide for colleagues on mixed hardware. He wants to state exactly where Claude Desktop stores the list of helper programs it launches on startup.

Those programs are local Model Context Protocol (MCP) servers, and the list lives in a JSON file named `claude_desktop_config.json`. The file tells Claude Desktop which servers to run and how to connect to them, so a configured server starts automatically whenever the application launches. Its location depends on the operating system:

- macOS: `~/Library/Application Support/Claude/claude_desktop_config.json`
- Windows: `%APPDATA%\Claude\claude_desktop_config.json`
- Linux: `~/.config/Claude/claude_desktop_config.json`

For colleagues who would sooner click than navigate folders, the guide can add that "Edit Config" in the "Developer" tab of Claude Desktop's settings opens this file or creates it. Saved changes load only after the app is completely quit and restarted.